**Yes, and don't ask again for `<name>` in `<path>`**

**Yes, and don't ask again for `<name>` in `<path>`** is one of the options on the Claude Code CLI prompt for approving a dynamic workflow, a script that orchestrates many subagents. Selecting it starts the run and turns off the prompt for that one workflow in that one project from then on. Claude Code offers it when you run a bundled workflow such as `/deep-research`, a saved workflow, or a plugin workflow by name. It is absent when the script is one Claude wrote for the current task.